Six claims make up the payload of the token that authenticates a user joining a meeting through the Zoom Meeting SDK. Three are timestamps: `iat` records when the token was issued, `exp` is the expiration timestamp and `tokenExp` is the token expiration timestamp. The other three are `sdkKey` for the SDK Key, `mn` for the meeting number and `role`, where 0 is participant and 1 is host.

```javascript
const payload = {
  sdkKey: SDK_KEY,
  mn: meetingNumber,
  role: role,
  iat: iat,
  exp: exp,
  tokenExp: exp
};
```

The Zoom plugin's authorization reference gives this as the Meeting SDK's JSON Web Token (JWT) structure.